**Streaming input and `ClaudeSDKClient`**

Streaming input and `ClaudeSDKClient` are the two mechanisms that keep sessions open in the Claude Agent SDK's long-running session pattern, in which persistent containers serve ongoing work. They belong to different languages. Streaming input is what the TypeScript Agent SDK uses to add turns to a session that is already active. `ClaudeSDKClient` is what the Python Agent SDK uses to hold a session open across turns.